**How do users sign in to our bootstrap server with the company identity provider?**

*We already run an OpenID Connect provider, and I'd love for Claude Desktop to use it when fetching config. And what happens if I configure nothing?*

Set `bootstrapOidc`, an object key available since Claude Desktop 1.10628.0 that describes your organization's OpenID Connect identity provider. The user signs in through a browser, and the resulting token is sent as Bearer to your bootstrap server, the HTTPS endpoint that returns the user's configuration. When `bootstrapOidc` is unset, the bootstrap sign-in instead uses a device code on the bootstrap server's own origin. An exception applies if you set `bootstrapHeaders` or `bootstrapHeadersHelper` without `bootstrapOidc`: no per-user sign-in is then required. The key is MDM only, so a server response can't supply it.